**Q: I'm adding a helper to the Anthropic Python SDK. Since this is the v1 line of the SDK, I assume I can write for Pydantic v2 and ignore Pydantic v1?**

No. The CLAUDE.md in the anthropic-sdk-python repository says that code must work under Pydantic v1, and `./scripts/test` runs the suite under Pydantic v1 on the oldest supported Python.

The file gives two instructions for staying compatible. To read a model's fields, use `anthropic._compat.get_model_fields`. For any other difference between Pydantic v1 and v2, route it through `_compat.py` or `_models.py`. Your helper should therefore rely on those two modules wherever the Pydantic versions behave differently.